A newsroom's systems administrator, Grace, hears from reporters that the Slack assistant refuses every request and says something about Routines. The reply begins "Claude Tag is unavailable because Routines aren't enabled for your organization."

Claude Tag, which answers mentions of Claude in Slack, uses the word Routines for scheduled tasks, so the control to look for is labeled **Scheduled tasks**. As an admin, Grace does the following:

1. Go to **Organization settings > Capabilities** at `claude.ai/admin-settings/capabilities#claude-code-routines`.
2. If the **Scheduled tasks** switch is off, turn it on.
3. Mention Claude again in Slack. A normal reply means the setting took effect.

The same reply can also mean that a restriction on the organization blocks Claude Tag. If the switch is already on, can't be changed, or doesn't clear the reply, Grace contacts the account team.